A developer at a catering marketplace packages menu-costing commands for coworkers and wants an automated safety check to run before anyone installs them. He finds the setting for it but cannot enable it.

The marketplace runs Claude Enterprise with customer-managed encryption keys (CMEK), and under CMEK skill and plugin security scanning is off. The setting cannot be turned on, and skills and plugins are installed with no scan. Any inspection of his package before installation has to come from his own team.

The missing scan does not affect how the package is stored. Every plugin version in the Plugins API is encrypted with the marketplace's key. That covers the version's display name, description, version number, release notes and files, along with its list of components, such as its skills and commands.